Slow responses on Claude Sonnet 5.6 have three remedies, meant to be tried in sequence. The opening move is `low` effort. Next comes prompting the model to do less thinking, a step that can hurt quality, most of all on reasoning-heavy tasks. When neither brings the Messages API response time down far enough, the remaining choice is a model where thinking can be turned off: Claude Sonnet 5.5, whose off setting is `thinking={"type": "between_tools"}` rather than `"disabled"`.